**`SELF_HOSTED_AGENT_PROXY_KEY_FILE`**

`SELF_HOSTED_AGENT_PROXY_KEY_FILE` is the environment variable that tells Claude Code's self-hosted Agent Proxy (public beta) where its key file is. In a Kubernetes pod, mount the key's Secret somewhere other than `/etc/agent-proxy/agent-proxy-key`, because the proxy's `doctor` command refuses a Secret volume's linked files at that path. The example Deployment mounts the Secret at `/etc/agent-proxy-key` and sets:

```yaml
env:
  - name: SELF_HOSTED_AGENT_PROXY_KEY_FILE
    value: /etc/agent-proxy-key/agent-proxy-key
```